Two teammates work on a math-contest problem generator. One wrote a rule for discarding old calculator output, the other a rule for discarding Claude's reasoning from earlier turns, and their Python code appends the rules to a list in whichever order the modules load.

Context editing on the Claude API (beta header `context-management-2025-06-27`) accepts both rules in one request. Thinking block clearing is `clear_thinking_20251015`, tool result clearing is `clear_tool_uses_20250919`, and both go in `context_management.edits`. Load order is not a safe way to build that array, because `clear_thinking_20251015` must be listed first whenever more than one strategy is present. The team can fix the order in one place:

```python
context_management={
    "edits": [
        {
            "type": "clear_thinking_20251015",
            "keep": {"type": "thinking_turns", "value": 3},
        },
        {"type": "clear_tool_uses_20250919"},
    ]
}
```

Each strategy is still configured independently.